Users of a travel-planning chat built on the Claude API stare at an empty bubble for a long while before any words appear. The developer cares about that opening silence more than the total time.

Some Claude models accept, at some effort levels, a setting that turns off only up-front thinking, meaning the reasoning a reply opens with. Other models reject it. This setting is a lever on time to first visible output, the wait until the user sees something.

Its benefit is conditional: it helps only where replies would otherwise open with a long think. The developer should first confirm from recorded conversations that long opening thinking is what fills the silence. If replies begin with little thinking, the setting gains nothing. It can cost quality too, so the itineraries need checking on the eval before the change ships.